**Usage and cost reports in the Anthropic Ruby SDK**

The usage and cost reports received additions in two releases of the Anthropic Ruby SDK. Version 2.21.0, dated 2026-12-14, added chat and session tags to the reports and put Claude Meetings into their product filter. Version 2.23.0, dated 2026-12-18, added Claude Science to that same product filter.